# Decision guide: client-side or server-side tools

Claude for Foundation Models, the beta Swift package for using Claude through Apple's Foundation Models framework on the OS 27 betas, supports two kinds of tools. They differ in where they run and where they are configured.

| | Client-side tools | Server tools |
| --- | --- | --- |
| Runs on | The device | Anthropic's infrastructure |
| What they are | Your types conforming to `Tool` | Web search, web fetch, code execution |
| Configured on | `LanguageModelSession`, with `tools:` | `ClaudeLanguageModel`, with `serverTools:` |

**Choose a client-side tool when the logic is your own Swift code.** The framework's tool mechanism needs no changes for Claude. When Claude calls the tool, the framework runs it locally:

```swift
let session = LanguageModelSession(model: model, tools: [FindRestaurantsTool()])
```

**Choose a server tool when Claude needs to search the web, fetch a page or execute code.** These complete within a single round trip, and the framework has nothing to invoke on the device:

```swift
let model = ClaudeLanguageModel(
  name: .sonnet5,
  auth: auth,
  serverTools: [
    .webSearch(maxUses: 5),
    .codeExecution,
  ]
)
```

Both `.webSearch` and `.webFetch` take two optional settings. One is `maxUses`. The other is a `domains` filter, written either as `.allowing([...])` or as `.blocking([...])`.

**Create several models when conversations need different server tools.** The session type belongs to Apple, which is why `serverTools` lives on `ClaudeLanguageModel`. An app that wants web search in one conversation and code execution in another builds a separate `ClaudeLanguageModel` instance for each set, then hands the right one to each session.